**Q: For cheap bulk tasks I always pick a smaller model like Claude Sonnet and turn its effort up. Any reason to even consider Claude Fable 5.1 there?**

Yes, add Claude Fable 5.1 at `low` effort to your comparison. Effort is its primary control for balancing intelligence, latency and cost, and at `low` it is often competitive with Claude Opus and Claude Sonnet models on cost per task while scoring higher. So wherever you would otherwise run a smaller model at a higher effort level, Claude Fable 5.1 at `low` deserves a slot in the test. "Often" is not "always," so measure on your own evals. One caveat: at `low`, Claude Fable 5.1 calls search and retrieval tools less often.